The pattern for `name` in Claude Platform's Workload Identity Federation is the same for issuers, rules and service accounts:

```text
^[a-z0-9-]+$
```

It permits lowercase letters, digits and hyphens only, and the value must be 1 to 255 characters long. A `name` such as `ci-deploy-2` is valid. Uppercase letters, underscores and spaces fall outside the pattern and are not allowed.